Cursor users who want the Claude Code extension can go straight to its install page and click **Install**. The link that leads there differs from the VS Code link only in its prefix: it starts with `cursor:` where the VS Code one starts with `vscode:`. For Cursor, open this link:

```
cursor:extension/anthropic.claude-code
```